**Q: Do I need to resend my system prompt and tool definitions on every turn of a message thread?**

No, and you must not. A message thread (beta, header `message-threads-2026-08-12`) lets the Claude Messages API hold the conversation on the server for a short time, so later requests carry only new messages. The first request, marked `"thread": {"type": "create"}`, is the only one that includes `system` and `tools`, together with any `cache_control` placed on them. Each follow-up, marked `"thread": {"type": "continue", "previous_message_id": "<previous response id>"}`, leaves both fields out completely. Setting them to `null` is no workaround: a continue request that contains either field, even with a `null` value, gets a 400.